**Adding to the preset system prompt without replacing it**

Suppose you want your Claude Agent SDK agent to know which tool categories it can look for with tool search (on-demand loading of tool definitions), and you also want to keep the preset system prompt intact. Select the `claude_code` preset and supply your text in `append`, which extends the preset's prompt instead of overwriting it. These TypeScript `query()` options do that:

```typescript
options: {
  systemPrompt: {
    type: "preset",
    preset: "claude_code",
    append: "You can search for tools to interact with Slack, GitHub, and Jira."
  }
}
```